Switching a caller of Claude Platform on AWS from SigV4 signing to an API key means that a custom IAM policy written for SigV4 needs one more grant. The added permission is a route-less, authentication-layer action, and it has no tie to any workspace ARN, so its resource is `"*"`. The action is `aws-external-anthropic:CallWithBearerToken`:

```json
{
  "Effect": "Allow",
  "Action": ["aws-external-anthropic:CallWithBearerToken"],
  "Resource": "*"
}
```